**Do the store and the sessions get separate arguments in the Python SDK?**

They share one `inputs` list, told apart by `type`. This Python call creates a dream in Claude Managed Agents, the job that reorganizes a memory store using past sessions (research preview on the Claude API):

```python
dream = client.beta.dreams.create(
    inputs=[
        {"type": "memory_store", "memory_store_id": store_id},
        {"type": "sessions", "session_ids": [session_a, session_b]},
    ],
    model="claude-opus-5-6",
    instructions="Focus on coding-style preferences; ignore one-off debugging notes.",
)
print(dream.id)  # drm_01...
```

The `memory_store` entry names the existing store, and the `sessions` entry lists session IDs. `model` selects the model that runs the pipeline. You can leave out `instructions`, which is optional. The returned `dream.id` begins with `drm_`.